Liam set up his e-commerce team's Claude Code machines so that Anthropic manages git access. He then turned on the option that saves a session's commits before the machine lets it go, and he assumed that push would authenticate the same way.

It doesn't. In a Claude Code self-hosted environment (public beta on Team and Enterprise plans), the `--push-outcome-on-release` flag makes a runner attempt a best-effort push of the session's outcome branches before release. That push uses the runner host's own git credentials, including on a runner that uses Anthropic-managed git.

Liam therefore needs to check which git credentials the host holds and whether they can push to the source remote. He should keep broadly scoped GitHub credentials out of anything a session can read, because Claude can use any GitHub credential it can read. He must also restrict who can push to `claude/*` refs before using the flag.